A bookkeeping startup sent 250 invoices to Claude together for categorizing and got 250 results back. The engineer treated the matching count as proof of success, until some rows turned out to have no category.

A Message Batch on the Claude API returns one result for every request, including requests that failed, so the count proves nothing. Each result has a `type` that says what happened:

- `succeeded`: Claude replied.
- `errored`: the request hit an error.
- `expired`: the 24 hours ran out before Claude got the request.
- `canceled`: the batch was canceled by its sender before Claude got the request.

The startup doesn't pay for errored, expired, or canceled requests. Checking each `type` shows which invoices need to go into a new batch. A `succeeded` result can still be a refusal, so its `stop_reason` also needs checking for `"refusal"`.